When a Claude Code plugin changes its name in a marketplace, settings that use the old name need to move to the new one. Version 2.1.193 improved plugin auto-rename so that this update to the user's settings happens automatically. Claude Code does it by following the marketplace's `renames` maps.